**Q: Our internal tool already tells employees when their Claude Enterprise spend limit request gets decided. Is there a flag for that situation?**

There is: `suppress_notification`. Pass `suppress_notification: true` on the Spend Limits API call when your own system handles telling the requester. It works on both outcomes, approving and denying an increase request. In the Python SDK the value is written `True`:

```python
client = anthropic.Anthropic()

increase_request = client.beta.organization.spend_limits.increase_requests.deny(
    "slir_01AbCdEfGhIjKlMnOpQrSt", suppress_notification=True
)
```

For an approval, add the same argument to `increase_requests.approve(...)` next to the `amount` you are granting. Either call needs an Enterprise Admin API key with the `write:spend_limits` scope.